`claude-plugins-official` is the name of Anthropic's official plugin marketplace for Claude Code. You don't have to add it yourself in the terminal: Claude Code adds it for you the first time you start an interactive terminal session. Other marketplaces are different. In an install command, the part after `@` names the marketplace, and if that name is anything other than `claude-plugins-official`, you must add that marketplace before the plugin can be installed.